**Attaching a skill to my agent with `ant apply`: do I point at `SKILL.md` or at the folder?**

Point at the folder. A skill is a directory with `SKILL.md` at its root, and the Claude API agent lists that directory's relative path. Suppose `skills/pr-summary/SKILL.md` contains frontmatter followed by instructions in Markdown:

```markdown
---
name: pr-summary
description: Summarize a pull request's changes and risks in the team's review format.
---

# PR summary

List what changed, why, and anything a reviewer should look at closely, in three short sections.
```

An agent file in `agents/` then attaches it in its own frontmatter:

```yaml
skills:
  - ../skills/pr-summary
```

The path climbs out of `agents/` with `..` and ends at the directory name. `ant apply` (CLI version 1.30.0 or later) fills in the skill's real ID.